Choosing a journal size and a worker count was the fine tuning left over after Anthropic rebuilt the system that selects tests for each code change, and Claude handled it mostly on its own. The journal is where workers append test results from CI runs before they are rolled up into per-test history. As of September 14, 2026, when Sachin Malhotra published his account, no instability had returned: he wrote that "our service has remained stable since." The system is Anthropic's test impact analysis service.